**Setup's finished and I'm tidying the repo. Which files should survive?**

*We just connected Amazon S3 buckets as customer-owned storage for Enterprise Frontier Safeguards (EFS, beta). One used Terraform, one used our own provisioning tool.*

Keep the originals for both, because restoring the IAM roles later depends on them.

For the Terraform bucket, preserve the whole folder. The repair is to run the apply command from the header of the bucket's Terraform file again, in that same folder, with the same region and values. Without the folder, contact your Anthropic account team at once.

For the other bucket, save the file from the **Connect storage** dialog. You re-create the roles under the same names, using its trust policies and permissions. If that file is gone, contact your Anthropic account team.